**Q: A single Claude call isn't giving me good enough results. I'm willing to pay more or wait longer. What simple multi-call patterns should I look at?**

Two Anthropic recipes from December 2024 in the Claude Cookbook (platform.claude.com/cookbook) address that trade. "Basic workflows" presents three simple multi-LLM workflow patterns, meaning workflows with more than one model call, that give up cost or latency in exchange for improved performance. "Evaluator optimizer" presents a workflow pattern with two roles: one LLM generates, and another LLM evaluates the result in a feedback loop. Read "Basic workflows" for simple starting patterns, and turn to "Evaluator optimizer" if you want a second model's evaluation feeding back into generation.